An event planner keeps every vendor schedule in one online tool. Her contract lets the software company shut the account at once if she breaks the terms, and she pictures that happening the week of a wedding.

The contract-review skill in Anthropic's Small Business plugin covers this clause in its SaaS example: "Vendor may terminate this Agreement immediately upon Customer's material breach." It is flagged yellow, which means negotiate if possible. The example gives three reasons: the customer has no chance to fix the breach, the word "material" is undefined, and access to data could be lost mid-project.

The recommended ask is a 15-day cure period, meaning time to correct the breach after written notice. The suggested language reads: "...upon written notice and Customer's failure to cure such breach within fifteen (15) days."